**Q: I shipped a new version of a sub-agent, but my Claude Managed Agents coordinator keeps using the old one. Why?**

The roster, the list of agents a coordinator can delegate to, is snapshotted when the coordinator is created or updated. Update the coordinator to pick up newer sub-agent versions.

You declare the roster on the coordinator agent with `multiagent:{type:"coordinator", agents:[…]}`. Entries come in four forms:

```
{type:"agent",id}                      latest version at create time
{type:"agent",id,version}              pinned version
{type:"self"}                          spawn copies
{type:"advisor", model:"<model id>"}   an advisor model
```

An unpinned entry therefore means the latest version when the snapshot was taken.